A performance problem sometimes reaches beyond one function. It may be spread over multiple files, it may demand coordinated changes across services, or it may need automated tests to confirm that a fix worked. For any of these three situations, Anthropic's advice is to use Claude Code, its agentic terminal coding tool. That recommendation appears in the October 6, 2025 article "Optimize code performance quickly," where Anthropic compares Claude Code with the Claude.ai web interface.